`curl -I` tests whether an HTTP MCP (Model Context Protocol) server's URL is reachable from your machine, which is useful when Claude Code can't connect to the server. Pass it the URL you configured. For Sentry's hosted server, the command is:

```bash
curl -I https://mcp.sentry.dev/mcp
```

PowerShell needs a small change. There, `curl` is an alias for `Invoke-WebRequest`, so type `curl.exe` to send the request through the real curl binary.